Behavioral anchors, in the interview guide reference of the job-post-builder skill (Anthropic's small-business plugin), are written descriptions of what a score of 1, 3 and 5 looks like for a given competency on the 1–5 rubric. The reference says to write them out for every competency. Doing so gives interviewers a shared frame of reference, prevents grade inflation, and means they aren't just using their gut.